**Triggering a named skill from Python and reading what it produced**

A Python script that needs the findings of the skill saved at `.claude/skills/security-check/SKILL.md` doesn't have to phrase a request and rely on Claude to pick the skill. Using the Claude Agent SDK, it passes `/security-check` as the prompt and filters the message stream for the successful result:

```python
import asyncio
from claude_agent_sdk import query, ClaudeAgentOptions, ResultMessage


async def main():
    options = ClaudeAgentOptions(max_turns=10)
    async for message in query(prompt="/security-check", options=options):
        if isinstance(message, ResultMessage) and message.subtype == "success":
            print(message.result)


asyncio.run(main())
```

The text arrives in the `result` attribute of a `ResultMessage`, one of the messages that `query()` yields.